**I added Anthropic's text editor tool to my Claude API request, so I assumed Anthropic's servers would open and edit my files. Nothing changed on disk. What did I miss?**

The text editor tool (`str_replace_based_edit_tool`) is client-side: it runs in your environment, and Anthropic's servers don't perform the file operations. Anthropic defines the schema, and Claude uses it to send you a command inside a `tool_use` content block, such as a request to view a path or replace a string. Carrying out that command is your application's job. Your code reads the file or makes the edit, then sends the outcome back so Claude can continue. Until you write that handler, the response only contains a request and your files stay as they were.